To keep two groups from reaching each other's vault credentials in self-hosted Claude Managed Agents, separate them at the deployment level. Every deployment gets a distinct identity, plus a distinct name prefix in the secret manager or a distinct key vault. A shared deployment can't provide that separation, because the server accesses its secret manager as one identity with read access to everything under the prefix.